**`inferenceGatewayAutoModeServerChecks`**

`inferenceGatewayAutoModeServerChecks` is the Claude Desktop key behind the **Server-side Auto mode checks** setting on LLM gateway deployments. Setting it to `false` has Claude Code's built-in safety check review Auto mode's actions, in place of the model provider behind the gateway. The value `false` also stops the review of shell commands in **Manual** mode. Keep the setting off only until the gateway meets the requirements for Auto mode checks, because the built-in safety check ends for all organizations on February 16, 2027.